Anneke, who coaches new hires at a recruiting firm, wrote a candidate-screening agent for the anthropics/agent-sdk-workshop repository. She wants trainees to edit the agent's standing instructions, but they either rewrite everything at once or touch nothing.

The repository's agent README template handles this in the part titled "The system prompt", under "What to tinker with". A system prompt is the set of instructions that guides the agent. The template lists specific things to tune in it and pairs each one with a question:

```markdown
- [Specific thing to tune] — what changes?
- [Another specific thing] — does being explicit help?
```

Anneke fills in the first line with "The order in which qualifications are weighed — what changes?" and the second with "Stating when to ask for a human review — does being explicit help?" Each trainee now has one edit to make and one result to look for.